**Writing an offboarding runbook for our product on Claude Platform. At what point should a user profile be deleted, and does step order matter?**

Two events call for deleting a user profile, which is the `uprof_` record you keep for one end customer: the customer closes their account, or they ask you to erase their data.

For a customer who is leaving, the order does matter:

1. Stop sending the user profile's ID on that customer's requests.
2. Delete the profile with `DELETE /v1/user_profiles/{id}`.

Add two warnings to the runbook. The delete is permanent. Also, if the profile is attached to a workspace, the Claude API refuses the delete with a `400` until that workspace is archived, so check for attachments before you switch IDs or delete.